**Can I see when a federation issuer was changed, and by whom?**

There's an identity provider registered in our Anthropic organization that nobody on my team remembers adding. Does the Claude API give any history fields?

**Answer:** Yes. The `BetaFederationIssuer` object, which represents a registered external OIDC identity provider, has three pairs of timestamp and actor fields:

- `created_at` and `created_by_actor_id`
- `updated_at` and `updated_by_actor_id`
- `archived_at` and `archived_by_actor_id`

Fetch the object from the beta endpoint `GET /v1/organizations/federation_issuers/{federation_issuer_id}` using the issuer's `fdis_...` ID. You'll need an OAuth access token with the `org:admin` scope, since Admin API keys are not accepted.